**Q:** Writing help text for our members about Skill scan results in Claude Enterprise. Which outcomes let people use a Skill, and is a failed scan final?

**A:** With Skill content scanning turned on for claude.ai and Claude Cowork, usability depends on the scan:

- **Failed:** the Skill is blocked from use.
- **Not yet completed:** the Skill is also blocked from use.
- **Passed with a warning:** the Skill stays usable behind a caution notice.

A failure isn't always final. Organization owners can allow some Skills that failed the scan, and so can members whose custom role can manage **Libraries**. Keep the word "some" in your help text, since not every failed Skill can be allowed.